# Exercise: find three bugs in this turn loop

A developer wrote the Python function below for a Claude Managed Agents session with async tools enabled. `handle(event)` returns True when the turn is over, and returns False without acting when the event's ID is already in the set `seen`.

```python
def run_turn(message) -> None:
    client.beta.sessions.events.send(session.id, events=[message])
    history = list(client.beta.sessions.events.list(session.id))
    with client.beta.sessions.events.stream(session.id) as stream:
        if any(handle(event) for event in itertools.chain(history, stream)):
            return
```

Ignore reconnection. Which three changes does it need?

## Solution

1. **List the history after the stream opens.** A stream delivers only what happens once it is open, so an event between the listing and the opening is in neither. Move the listing inside the `with` block.
2. **Filter the history.** Keep only events whose `processed_at` is set.
3. **Mark old idles first.** A `session.status_idle` event ends the turn unless its `stop_reason.type` is `requires_action`, and `session.status_terminated` ends it too. On a second turn, the replayed history holds the first turn's idle, and `any` stops there.

```python
for event in client.beta.sessions.events.list(session.id, types=["session.status_idle"]):
    seen.add(event.id)
client.beta.sessions.events.send(session.id, events=[message])
with client.beta.sessions.events.stream(session.id) as stream:
    history = [e for e in client.beta.sessions.events.list(session.id) if e.processed_at]
    if any(handle(event) for event in itertools.chain(history, stream)):
        return
```

The `any` line was already correct: it handles history before live events and stops at the first one that ends the turn.

Some limits remain after the fix. `seen` lives in memory and is lost on restart, and the design assumes one turn at a time on a session this process created. Once reconnection is added, it can also start a call from a terminated subagent thread unless it tracks `session.thread_status_terminated`.